**Recognizing a successful Workspace lookup in the Claude API**

An HTTP 200 status with a JSON object marked `"type": "workspace"` is what a caller receives after successfully retrieving a Workspace by its ID through the Claude API. The object carries further fields alongside that marker, among them `id` and `name`. The API reference names this return type `BetaWorkspace`, and the operation that produces it is Get Workspace, a beta endpoint reached with `GET /v1/organizations/workspaces/{workspace_id}`.